Seeing an error from a dynamic workflow run is no reason to cross that run off. In Claude Managed Agents (beta), a client that dropped a run's ID on `workflow_run.error` would count an open run as finished. Removal from the set of open runs belongs to a single event, the same one whose `result.type` says how the run ended: `workflow_run.status_ended`. A TypeScript client handles it this way:

```typescript
case "workflow_run.status_ended":
  openRuns.delete(event.workflow_run_id);
  console.log(`Run ${event.workflow_run_id} ended: ${event.result.type}`);
  break;
```